A lab technician looks after shared Windows PCs, where each user's Claude Code folder is linked to a drive on the network. Her cleanup script is meant to wipe Claude Code's data, yet it now reports a failure and the files are still there.

The command she runs is `claude purge`, and on Windows its behavior changed in Claude Code 2.1.345 (December 10, 2026). In a few setups, such as `~/.claude` linked to a network share, it leaves the data in place and exits with status 1. Its output lists what to delete by hand. The technician should read that output and remove the listed items herself. Her script should treat status 1 from `claude purge` as a sign that data may remain, and save the output for whoever finishes the job.